**Editable protocol section files**

To make regeneration easier, the separate section files of a protocol are retained alongside the combined draft. Sections 1-6 go into `02_protocol_foundation.md` (Step 2), sections 7-8 into `03_protocol_intervention.md` (Step 3) and sections 9-12 into `04_protocol_operations.md` (Step 4), which also yields the concatenated `02_protocol_draft.md`. People can read all four and change them by hand. Anthropic's clinical-trial-protocol skill, in the anthropics/healthcare GitHub repository, refers to them as markdown waypoints.